**Q: How do I get the environment key onto my Claude Code runner host without it landing in shell history?**

A: Write it to a file by reading from the terminal. For a Claude Code self-hosted environment (public beta, Team and Enterprise plans), create the secret directory first. `/etc/claude` needs root:

```bash
mkdir -p /etc/claude
```

Then run:

```bash
(umask 077 && cat > /etc/claude/environment-secret)
```

Paste the environment secret, press Enter, then press Ctrl-D. Because `cat` takes the value from your terminal input, the secret never becomes part of a command line in your history. The `umask 077` inside the subshell leaves the file readable only by its owner, the user who ran the commands, so a runner running as another user can't read it. Pass the file's path to `claude self-hosted-runner` with `--environment-secret-file`.